A food bank's volunteer developer checks the bill every Monday, worried that the weekly donor-outreach research agent might overspend. The board allows $12 per launch.

A scheduled deployment in Claude Managed Agents (beta, `managed-agents-2026-04-01`), which starts a session on a cron schedule, accepts the same `budget` object that a session does. `amount` is a string in cents, so `"500"` is $5 and $12 is written `"1200"`. `USD` is the only currency. In Python:

```python
deployment = client.beta.deployments.create(
    name="Donor research",
    agent=agent.id,
    environment_id=environment.id,
    async_tools={"type": "enabled"},
    initial_events=[
        {"type": "user.message",
         "content": [{"type": "text", "text": "Research new donors."}]},
    ],
    schedule={"type": "cron", "expression": "0 20 * * 5", "timezone": "America/New_York"},
    budget={"type": "limit", "max_list_cost": {"amount": "1200", "currency": "USD"}},
)
```

The cap is copied onto each session when it fires, so it limits every run individually. Writing `"12"` would mean twelve cents.